**How does the Zoom plugin's sample code react when meeting creation gets throttled?**

It waits and tries again a fixed number of times. The meeting lifecycle example in the Zoom plugin, part of Anthropic's knowledge-work-plugins repository, states that meeting and webinar create/update operations are limited to 100 per day per user. It wraps `createMeeting`, its helper that posts a meeting to the Zoom REST API and throws on a failed response, in `createMeetingWithRetry`:

```javascript
async function createMeetingWithRetry(accessToken, meetingData, maxRetries = 3) {
  for (let attempt = 1; attempt <= maxRetries; attempt++) {
    try {
      return await createMeeting(accessToken, meetingData);
    } catch (error) {
      if (error.message.includes('Too many requests')) {
        console.log(`Hit per-user limit. Attempt ${attempt}/${maxRetries}`);
        if (attempt < maxRetries) {
          await sleep(5000);  // Wait 5 seconds
          continue;
        }
      }
      throw error;
    }
  }
}
```

When the message includes `Too many requests`, the function pauses 5 seconds and retries, with three attempts by default. If the last attempt fails, the error is rethrown. Any other error is rethrown immediately.